**Three of our closed jobs for one part show nearly identical run hours per piece on the same operation. Claude for Manufacturing's data-consolidate skill would flag all three, not just the repeats, right?**

Right, provided they fall within about 1% of each other. The second test of the skill's backflush check, which looks for hours posted from a standard rather than measured, compares production work orders against each other. For each part and operation with two or more closed work orders, Claude compares run hours per unit. When two or more are within about 1% of each other, every one of them is marked `probable_standard`. This test is separate from the first one, which compares each row with the routing's run standard.